**Q: All I touched was the advisor's model name, and now existing Claude Fable 5.2 sessions return 400. I didn't edit any messages!**

You edited `tools`, though. The `model` of the advisor tool (beta) lives in its tool definition, and the prefix check on Claude Fable 5.2 and Claude Mythos 5.2 tests whether the `system` prompt, `tools`, or earlier messages changed before a thinking block. Requests that send back thinking blocks from before your change fail that check.

The clean fix is to use the new advisor in new conversations only. To continue existing ones, send the beta header `thinking-binding-controls-2026-08-01` and set `thinking.block_binding.prefix_mismatch_behavior` to `"drop_block"`. The affected thinking blocks are then dropped and listed in `input_transformations`. Treat that as a stopgap, since dropping blocks can raise output tokens.